Jane Street, the global trading firm, did not get autonomous research agents working easily. Anthropic's case study on the firm reports that its developers struggled for years to build AI agents that could complete research tasks on their own across large datasets. The early attempts are described as frustrating and inconsistent. By the case study's account, this changed as models became more capable and reliable.